**I bumped the version once. Do I have both new parameters?**

*Moved Claude's web fetch tool to `web_fetch_20260309` on the Messages API and assumed that unlocked `use_cache` and `response_inclusion` together.*

That version gives you one of the two. `use_cache`, which controls whether cached content may be returned, needs `web_fetch_20260309` or later. `response_inclusion` needs `web_fetch_20260318` or later. Neither belongs to the basic `web_fetch_20250910` definition, and both are optional. Choosing `web_fetch_20260318` covers both requirements. Your current version already accepts this:

```json
{
  "type": "web_fetch_20260309",
  "name": "web_fetch",
  "use_cache": false
}
```

`use_cache` defaults to `true`, and bypassing the cache increases latency, so keep `false` for explicit requests for fresh content or rapidly changing sources. Microsoft Foundry deployments hosted on Azure support only `web_fetch_20250910` and have neither feature.